Site supervisors at a construction firm open each week with a safety talk, and they want slides for it. The Go developer searches the SDK's tool union for a slide-making option and finds none.

Agent Skills on the Claude API, such as Anthropic's `pptx` skill for presentations, are not entries in `Tools`. The Anthropic Go SDK loads them through the request's `Container` field, using the `OfContainers` variant of the union. `Tools` still has to include a code execution tool, because skills need one. With `skills` holding a `[]anthropic.SkillParams`, the request looks like this:

```go
response, err := client.Messages.New(ctx, anthropic.MessageNewParams{
    Model:     "claude-opus-5-6",
    MaxTokens: 16000,
    Container: anthropic.MessageCreateParamsContainerUnion{
        OfContainers: &anthropic.ContainerParams{Skills: skills},
    },
    Tools: []anthropic.ToolUnionParam{
        {OfCodeExecutionTool20260521: &anthropic.CodeExecutionTool20260521Param{}},
    },
    Messages: []anthropic.MessageParam{
        anthropic.NewUserMessage(anthropic.NewTextBlock("Create a 3-slide presentation on ladder safety")),
    },
})
```